After upgrading her school's timetable client, Olga finds that it rejects every reply from an older room-booking server that nobody has updated. Her new validation demands a label stating the kind of result, and the old server never sends one.

Her check is too strict for the Model Context Protocol (MCP). Specification version 2026-07-28 requires servers to put a `resultType` string in each `result`, but servers implementing earlier protocol versions do not include it. For backward compatibility, clients MUST treat an absent `resultType` as `"complete"`, meaning that the request succeeded and the result holds the final content.

Olga applies a default in her TypeScript client:

```typescript
const resultType =
  "resultType" in response.result ? response.result.resultType : "complete";
```

The default covers only a missing field. A `resultType` that is present but unrecognized by the client MUST still be considered invalid.